Ignored, randomized, or turned into noise: these are the three fates of camera-motion wording in a 4-15 second Seedance 2.0 R2V (reference-to-video) segment, according to the QuickDesign skill. Seedance may simply choose its own motion. A set of three segments may show three visibly different motion personalities. The extra words may also compete with the scene description and with the quoted speech. The skill records this in `first-frame-not-camera-motion.md`, a reference file in the anthropics/claude-plugins-community repository.